**Decision guide: which reference topic answers a question about MCP tunnels in Claude Enterprise**

A team that runs the tunnel stack, the set of components deployed in its own network for an MCP tunnel in Claude Enterprise, can match a need to a documentation topic as follows.

**You want to change how the stack behaves.** Go to "Configuration". Proxy settings and chart values are the means of configuring the tunnel stack, and that topic lists both.

**You want to identify a release before installing or upgrading.** Go to "Releases", where versions and digests are published. Allow for verification in your firewall rules as well: cosign contacts `us-docker.pkg.dev` and `tuf-repo-cdn.sigstore.dev` on TCP 443 before an install or upgrade. The upgrade procedure itself is under "Migration".

**Someone supplied the wrong domain or ID and setup stored it.** Go to "Wrong domain or ID". A mistaken value that setup saved is correctable, and this topic covers the correction.

**Setup needs another run, or a certificate authority (CA) has been left unused.** Go to "Setup repairs", which covers both rerunning setup and revoking a CA that is not in use. Every run of `setup`, the setup component, with a setup token needs outbound TCP 443 to `api.anthropic.com`.

**You need to know how long a credential lasts or how far the feature can be stretched.** Go to "Limits and credentials" for credential lifetimes and maximums. To track when tokens and certificates expire, use "Expiry and renewal".

**You have only a symptom or an error message.** Start at "Troubleshooting", which pairs symptoms and errors with fixes.